To help a sales rep understand a prospect's world and identify angles for a meeting, the S&P Global plugin's tear-sheet skill sorts a company's business ties into four lists of 3-5 names apiece, all with one-line descriptors. The list labels are Customers, Vendors / Technology, Partners and Competitors. If no such data is available, Claude's instruction is to note "Relationship data not available" and continue. These lists make up Key Relationships & Ecosystem in the skill's Sales/BD (business development) template, published in anthropics/financial-services.